**Q: My executor fans all tool calls out to a thread pool and stamps `toolset_name` on every result. Will that work for Claude's computer use toolset?**

Both habits need changing. With the client toolsets on the Claude Messages API, `computer_toolset_20260801` and `browser_toolset_20260801`, several member calls in one turn form a batch action. Your application runs a batch action in order, so take those calls out of the thread pool and execute them one after another as they appear.

As for the field, only member results echo `toolset_name`. A result for a computer use member carries `computer`, and a result for a browser use member carries `browser`. Results for other tools, such as your custom ones, don't include it.